Workers in a commercial greenhouse wear headsets, and a Python voice assistant speaks Claude's brief remarks aloud before each lookup so they know it is busy. The speech code listens only for ordinary reply text. On some steps the headset stays silent, though the logs show a remark filed under reasoning.

A note before a tool call can take two forms on the Claude API. In Anthropic's thinking-with-tools tutorial on `claude-opus-5-6`, a line such as "I'll start with the product record." prints as a `text` block. When the note is a progress update, it prints as thinking. Code that wants both kinds handles both block types:

```python
match block.type:
    case "thinking" if block.thinking:
        print(f"[thinking] {block.thinking}")
    case "text":
        print(f"[text] {block.text}")
```

The request sets `thinking={"type": "adaptive", "display": "summarized"}` so that thinking blocks carry text. Claude's reasoning arrives in `thinking` blocks too.